The Supabase plugin listed in the Claude plugin marketplace is the official Supabase plugin for Claude Code. Its package has two parts: a set of bundled Supabase skills and MCP access. Together these cover five areas of work, namely project management, database work, auth, storage, and Postgres best practices.